**Get Agent (Claude API, Managed Agents, beta)**

Get Agent is a beta endpoint of the Claude API that belongs to Managed Agents. It retrieves a single agent, identified by its ID, and returns that agent's definition as a JSON object. The HTTP method is GET, and the agent's ID goes at the end of the path:

```
GET /v1/agents/{agent_id}
```

The `{agent_id}` placeholder is replaced with the ID of the agent being looked up, such as `agent_011CZkYpogX7uDKUyvBTophP`.